`NewToolRunnerStreaming` gives Go applications a ready-made loop for streaming Claude's output while tools are available. It lives under `client.Beta.Messages` in the Claude API Go SDK and is a beta feature. The runner it creates builds each message from the stream and executes the tool calls in that message, so the application writes neither part.

```go
runner := client.Beta.Messages.NewToolRunnerStreaming(tools, anthropic.BetaToolRunnerParams{BetaMessageNewParams: params, MaxIterations: 5})
```

Here `tools` is a `[]anthropic.BetaTool` and `params` is a `BetaMessageNewParams`.